**Where's the rest of it? A connector's `tool_result` in my Claude cloud transcript begins with a path and a few lines of preview.**

Look at the end of that same block. In some organizations Claude can save a connector result to a file, and the Compliance API remote session transcript (Claude Enterprise only) then shows the file's path and a short preview. After those come one or more extra `text` entries. Each starts with the line `[Text from file <path>]`, followed by saved text, so read all of them and not only the first.

If the block has no such entries, that can be normal. They can be absent, for example when the result was too long to show in the conversation. Entries that are present are truncated to 10,000 bytes unless you pass `tool_result_max_bytes=-1`.